**Q: Confused about thinking versus effort in the Claude API. Does one depend on the other, and which should I adjust to get deeper reasoning?**

Effort doesn't require thinking. It sets how many tokens Claude spends and applies to every output token, so it has an effect on requests with thinking active and on requests without it. When thinking is active, the thinking tokens fall under effort as well, together with text and tool calls. For reasoning depth, effort is the recommended control wherever adaptive thinking is available. On Claude Opus 5.6 and Claude Fable 5.2, where adaptive thinking is always on, you raise or lower `output_config.effort` in a Messages API request to change how much the model thinks.